Metadata-only OpenTelemetry events from a cloud scheduled task are expected when a Team or Enterprise organization has deployed the `otlpContentCapture` key to devices but never saved an organization-wide selection. Runs that start their own session don't follow that key, and the Cowork monitoring setting they do follow is the **Content capture** checkboxes. The exception is a run that continues an existing session, whose events carry the same content as that session.